**API keys in a Claude Console organization: default limits**

API keys are one kind of credential for Claude Platform, and their default reach narrowed on January 7, 2027. According to that day's release note, a key could no longer perform sensitive actions in a Claude Console organization. Inviting members was the example given, offered as one such action and not as a complete list. The block was announced as the default behavior for keys.